Export CSV, on the spend by project or tag page under Organization settings in claude.ai, produces a file that supplies IDs for the beta project tag endpoints. Using it takes a role that can view spend by project. The file covers classic projects and projects in the new projects experience that had spend in the chosen period, up to the last 30 days. With grouping by project, each ID appears in the Project ID column.